**Q: Two odd things since we upgraded to Claude Haiku 5.5. Responses sometimes start with a `thinking` block that has no text, though I never turned thinking on. And the same prompts count as more tokens. Bugs?**

Both are expected. Claude Haiku 5.5 has adaptive thinking on by default, so a response can open with `thinking` blocks without your asking. Their text is left out unless you set `thinking.display` to `"summarized"`. A parser that assumes the first block holds the answer needs to check block types.

The token increase comes from the tokenizer. Claude Haiku 5.5 uses one that yields more tokens for identical text than Claude Haiku 4.5 did, so recount your prompts on the new model before reusing old estimates.